A legal operations manager knows that the acquired company's agreements sit in a Box folder, but nobody has built a list of them. He needs to know who the other party is in each one and whether it can be transferred.

In its `--contracts` mode, the integration-management skill in Anthropic's claude-for-legal corporate-legal plugin can draw the list from a connected repository: Google Drive, Box, SharePoint, or a VDR (virtual data room) that is still accessible after closing. He supplies the folder path or folder name. For each document found, the skill tells Claude to record the filename and file path, then read the document and identify the counterparty, the contract type (from the header or subject matter), and the assignment clause text. Claude also captures change of control clause text if present and annual value if stated.